Health records aren't ready in Claude the moment setup ends. Retrieval and preparation run in the background for anywhere from 10-30 minutes, with the types and size of the records determining the wait. An email notification signals that the data is connected and the first conversation can begin. For US users on Pro, Max, or Ultra setting up the HealthEx connector, clicking Access Records starts this process, and Finish and Return to Claude completes their part.